Over 950 MCP servers, with millions of people using them daily, was the count Anthropic gave on July 28, 2026, the day the MCP 2026-07-28 spec of the Model Context Protocol went live. The number describes the servers listed at that date in one place within Claude: the connectors directory, to which developers can submit their own MCP servers.